**Q: For speed testing on the Claude API, I listed every effort level below the default. Complete list?**

Not yet; it needs two corrections. First, filter it. Keep only the effort levels that your Claude model accepts together with the `thinking` setting your code actually sends, because the valid levels depend on that combination.

Second, extend it upward. Effort sets how many tokens the model spends and, in an agent loop, usually changes how many calls a task takes, so levels above the default belong in the sweep alongside those below it. A higher level costs money, so count what it adds per task against your cost limit. Defaults also differ between models, so set effort explicitly in each run.